**Feature support by inference provider (self-hosted Claude Managed Agents)**

Feature support in self-hosted Claude Managed Agents partly depends on the inference provider, the service that answers your server's model calls. Web tools, inference regions, model fallback and fast mode all differ between providers. An unsupported feature does not always produce an error, so review support before you pick a provider and again before you move to another one. Model and region can change what is supported too, which makes the provider's own documentation part of the check.